**One SendEvents envelope for two message types**

SendEvents, the request that delivers events to a session in Claude Managed Agents (beta), takes a JSON object whose `events` key holds an array. Both `user.message` and `system.message` events use this envelope, and the `type` value on each event says which one it is. A `system.message` event appends system-level context and works only on models that support it; Claude Sonnet 5, for example, does not. A minimal user message body is:

```json
{"events": [{"type": "user.message", "content": [{"type": "text", "text": "Hello"}]}]}
```